**Lists that split at a quote or code block**

A quote or code block that looks cut off from its bullet is a formatting slip that Claude Opus 5.6 can make: the bullet ends with the block, the block isn't indented, and the list breaks apart. Anthropic saw it most often when the model wrote messages through a tool. The fix is a system prompt instruction telling the model to indent any such block beneath the bullet it belongs to, keeping a single list. With that indentation instruction in place, the lists in Anthropic's tests no longer split.